`kubernetes/server/chart` is the path, relative to the top directory of the extracted release archive, of the server's Helm chart for self-hosted Claude Managed Agents. Install it on Kubernetes into the namespace `cma-server`, passing your values file:

```bash
helm install cma-server kubernetes/server/chart --namespace cma-server -f cma-server-values.yaml --wait
```

The Helm release is called `cma-server`. Should this first attempt fail, remove that release with `helm uninstall` and only then install again.